**Q: I take it that anything returning data from an MCP server should be a resource, and tools are only for actions. Correct?**

Not quite. Side effects are one reason to choose a tool, but data retrieval can belong in a tool as well. The `build-mcp-server` skill's reference on resources and prompts, in the `mcp-server-dev` plugin of anthropics/claude-plugins-official, says a Model Context Protocol (MCP) tool is better than a resource in three cases:

1. The operation has side effects.
2. The result depends on parameters Claude chooses.
3. You want Claude, not the host UI, to decide when to pull the data in.

A resource is URI-identified data that the host decides to load. So a read-only lookup still calls for a tool when Claude should choose its parameters or its timing.